Super Teacher, an AI tutoring platform for elementary schools that uses Claude, set a safety bar requiring that no code or content reach children without explicit human review and approval. According to Anthropic's case study, the team therefore needed a solution that could rapidly produce engaging lessons and interactive games while maintaining that standard. Founder Tim Novikoff stated the rule for software directly: "No code goes into production without explicit human review and approval."